**Q: Am I right that EFS ZDR launched on AWS and Google Cloud but not yet on Microsoft Foundry?**

Yes, as of Anthropic's December 17, 2026 announcement. At that point, companies could offer Enterprise Frontier Safeguards zero data retention (EFS ZDR) to eligible customers in public beta on four platforms: the native Claude Platform, Claude Platform on AWS, Amazon Bedrock, and Claude on Google Cloud. Anthropic described support for Microsoft Foundry as coming soon. Companies can also deploy Enterprise Frontier Safeguards through consulting partners like Accenture, KPMG, and PwC.